A startup founder adds calendar booking to a personal assistant agent, and users report that travel planning, which worked last month, now seems worse. She cannot tell whether each new feature helps or hurts overall. Anthropic's article "Building agents with the Claude Agent SDK" addresses this situation directly: if an agent's performance varies as features are added, build a representative test set for programmatic evaluations, also called evals, based on customer usage. Evals here are checks run by program over that test set rather than judged case by case by hand. Because the article says to base the set on customer usage, the founder would draw it from the kinds of requests her users actually send, including travel planning and calendar booking, and run it as she adds features.